**Q: One of our agents occasionally needs extra rights for a particular job, and leaving them switched on all the time feels wrong to me. What's the recommended pattern?**

Use dynamic privilege adjustment based on task requirements, which is the Enterprise tier of privilege scoping in Anthropic's guide "Zero Trust for AI agents". Permissions are elevated only when a specific task requires them, the agent returns to its baseline permissions after the task completes, and all privilege changes are logged. The guide compares this to an operating system that prompts for an administrator password and then returns to standard permissions afterward. Enterprise is the tier it recommends for most organizations with significant deployments.